A support team keeps one saved Managed Agents (beta) agent but wants tomorrow's test session to use another model. The change belongs on session create, where the `agent` parameter can carry replacement values for `model`, `system`, `tools`, `mcp_servers` or `skills`. These replacements are scoped to the session being created. The object that carries them has the type `agent_with_overrides`, and `version` may be included or left out.

```typescript
// TypeScript: value of `agent` for client.beta.sessions.create
const agent = {
  type: "agent_with_overrides",
  id: "agent_abc123",
  version: 2,
  model: { id: "claude-opus-5-5" },
};
```